Why might a model gateway with a correct address and a valid credential still leave a self-hosted Claude Managed Agents server unable to finish any turn? One explanation is a mismatch in delivery mode: the server has streaming on, and the gateway won't take streamed calls. As long as both conditions hold, no turn gets through. Either the gateway is changed to accept such calls or, where that can't be done, streaming is turned off on the server.